An organization that wants its desktop users to reach Claude models through Microsoft Foundry hands the job to its IT administrators. Their work starts on the Microsoft side, where Microsoft Foundry has to be set up. Next comes a decision about how the organization will authenticate, and then the app is configured to point at the Claude models on Microsoft Foundry. The result is Claude Desktop on 3P with Microsoft Foundry, where 3P stands for third-party.